# How to Assess Your Team's Readiness for Multiplayer AI

Multiplayer AI means bringing AI agents into your team's work. These steps follow the organizational checklist lesson in Claude Academy's course "Building Effective Human-Agent Teams."

**Step 1: Assess before you launch.** Do this before agents arrive, and be honest about it. An accurate picture of where your team stands helps you plan a successful multiplayer AI launch in your organization.

**Step 2: Go through the five checks.** Confirm whether your team has each of the following:

- Information that is open and searchable for people and agents
- Owners written down, with agents among them
- The right tools for each teammate, agents too
- A check on an agent's key work before a person sees it
- A written north star, the team's clear goal, that everyone can point to

**Step 3: Complete the readiness exercise.** The lesson presents five statements about your team and asks you to rate them. Your ratings are used to build a prompt.

**Step 4: Take the prompt to Claude.** The exercise's output is that prompt, and you bring it to Claude to turn the gaps you identified into a plan.

**Step 5: Reflect on two questions.** The lesson closes with a pair of prompts for reflection. First, consider which of the five readiness questions your team would disagree about most. Second, ask what is private by habit on your team that could be open on purpose.